**I'm heading somewhere I've never visited and I care a lot about staying in a good part of town. Can the DirectBooker plugin for Claude actually help me narrow things down, or does it just spit out a list of names?**

It is meant to do more than list names. According to its Claude marketplace listing, DirectBooker helps travelers discover, compare and book hotels at their destination, and it looks for accommodation by neighborhood, by vibe and by the amenities you need. For the comparison step, the listing says you can see photos, real-time rates and availability for every property. So you could look for places in the area you want, view what each one looks like, and check current prices and open rooms before choosing.